**Where to post an event for a Managed Agents session**

A developer who has the ID of a Claude Managed Agents session and wants to pass it a user message makes an HTTP POST whose URL contains that ID. Against the Claude API, the request goes to the address below, where `$SESSION_ID` stands for the target session:

```
POST https://api.anthropic.com/v1/sessions/$SESSION_ID/events
```

The target session is named in the URL path, between `/v1/sessions/` and `/events`. This beta operation is called Send Events, and its general path form is `/v1/sessions/{session_id}/events`.